An offer call can begin with what a particular finalist brings instead of a pitch that would fit anyone. In Claude Cowork, the details come from the candidate summary stored in the folder Claude has access to, and they reach the screenshare deck when the prompt requests personalized content. A phrase that does this is "why we're excited about them."